**Cloud container or self-hosted sandbox? A comparison for Claude Managed Agents**

Where an agent's work runs is an environment question in Claude Managed Agents. An environment has cloud and networking configuration, management endpoints and a reuse model. Two arrangements are worth comparing.

*Cloud containers.* The things to consider are the runtime, the image configuration, and the network and storage settings.

*Self-hosted sandboxes.* This arrangement is selected through the config type:

```
config: {type: self_hosted}
```

Selecting it brings in a longer list of parts:

- `ANTHROPIC_ENVIRONMENT_KEY`
- `EnvironmentWorker.run` and `handle_item`
- `environments.work.poller(drain)`
- `beta_agent_toolset`
- `ant beta:worker poll` and `ant beta:worker run`, two commands of `ant`, the Anthropic CLI

A self-hosted sandbox supports being woken by a webhook. It supports memory stores too, which involve `ANTHROPIC_WORK_SECRET`, `memory_sync_interval` and `memory_sync_deletions`.

*The responsibilities that come with hosting.* For a self-hosted sandbox, four security matters are the customer's own: hardening, egress, key custody and trust boundaries. A team weighing the option can name an owner for each of the four before committing to it.

*A way to decide.* Write down what the agent needs from its runtime, image, network and storage, and check that list against the cloud container settings. Then check the four responsibilities against the people available to carry them. A team that has no one to manage egress or hold keys is missing part of what self-hosting asks of the customer.